A freight company's developer has written a dispatch assistant and wants to save its persona and tools once for reuse. The company buys cloud services from both AWS and Google Cloud, and she hasn't been told which one the project will land on. She worries that the choice could rule out the approach or narrow her model options.

The saved definition she wants is an agent configuration in Claude Managed Agents: a versioned resource holding the model, system prompt, tools, MCP servers and skills, referenced by ID at the start of each session. It is offered in beta, with all models, on four platforms:

- Claude API
- Amazon Bedrock
- Claude Platform on AWS
- Claude Models on Google Cloud (Anthropic managed)

Either cloud is therefore covered. One caution applies if the company picks Amazon Bedrock: some agent configuration behavior works differently there, so she should check the Bedrock specifics before building.